**Where usage conditions belong in SKILL.md**

Because the body of a skill's SKILL.md loads only once the skill has already triggered, guidance placed there about when to use the skill arrives too late to help Claude. Every such condition goes in the frontmatter `description` field, which is the skill's main trigger. The skill-creator skill, in the financial-analysis plugin of `anthropics/financial-services`, gives this rule and singles out body sections titled "When to Use This Skill" as unhelpful.